Models API queries give programmatic access to a model's limits and capabilities, and Claude Haiku 4.5 is among the models that can be looked up this way. A script or service can therefore obtain this information itself, with no person copying it from a reference page. The Claude API model ID of Claude Haiku 4.5 is `claude-haiku-4-5-20251001`, and `claude-haiku-4-5` is its alias.